**Reply to a teammate: "How do I force a rescan of my pipeline build?"**

You wrote that the new build of our organization-owned plugin has `content_scan.status` of `errored` with the reason `scan_unavailable` (written with hyphens if your request sends the `ce-plugins-2026-09-01` beta).

The Claude Platform Plugins API has no request for a new scan, and reading the version will never start one. The retry that claude.ai may offer will not help either. It scans the plugin's waiting version, or the served version if none is waiting, and it cannot reach a pipeline's new build. Because our plugin sits in a `manual` marketplace, you can upload the same files as a new version, which gets its own scan. With neither route open, the answer would be to contact support.

Hold that upload for now. `scan_unavailable` has two meanings: either this scan could not run, or results are unavailable at the moment. In the second case, every scanned version in a response shows that reason, including versions whose scan is `completed`.

Read the version again in a few minutes, and act on any changed result. If it is unchanged, list the plugin's versions, and act on a different result if this version shows one there. When some other scanned version in the list reads anything besides `scan_unavailable`, your build's scan really could not run, and a new scan is the right move.

If they all read `scan_unavailable`, keep rechecking and upload nothing. Pick a cutoff, for example 1 hour. At the cutoff, get a new scan only if no version has ever had a `pass` or `warn` scan. Otherwise, try again later.